**Sector overview from calls, filings and reports: doable?**

I've been asked for a view on a sector I don't cover. The raw material is earnings calls, SEC filings and some research reports. Can Claude pull that together?

**Answer:** Market research is one of the common uses of Claude for Financial Services. It can help synthesize exactly those three kinds of material (earnings calls, SEC filings and research reports) into a comprehensive market view. It also compiles sector trends, competitive analysis and company comparisons using data from integrated sources, meaning the financial data providers Daloopa and Morningstar, which Claude reaches through integrations called Connectors.